**Stuck on the June fallback beta for now. How do I get past the 400 about an unsupported effort?**

Set the whole field on the entry. With `server-side-fallback-2026-06-01`, the Claude API returns a 400 error whenever a model in your `fallbacks` list doesn't support the request's `thinking`, effort, or task budget.

Two June behaviors shape the fix. An entry's `output_config` replaces the request's entire object, so include every part you still want, not just the effort. And `null` won't help, because this beta treats `null` on an entry as not set.

The newer beta, `server-side-fallback-2026-07-01`, works differently: unsupported values drop to the model's default, and `output_config` is combined field by field.